The team behind a warehouse inventory assistant wrote a cleanup step that discards any piece of Claude's response with no words in it, on the theory that blank pieces are corrupt. It regularly throws away thinking blocks, the `content` entries of type `thinking` that hold Claude's reasoning.

On the Claude API, a blank `thinking` field is not a defect. The field can be an empty string whichever `display` value the request used, including `"summarized"`. What keeps the block valid is its `signature`, which holds the full thinking in encrypted form. This block is therefore valid:

```json
{"type": "thinking", "thinking": "", "signature": "EqQBCgIYAhIM1gbcDa9GJwZA2b..."}
```

The cleanup step should leave such blocks in place. When the assistant returns tool results, every thinking block of the turn in progress has to go back, empty ones included.